Client View and Component View are the two view types of the Zoom Meeting SDK for web, and each is tied to its own identifier in code. Client View uses `ZoomMtg`, while Component View uses `ZoomMtgEmbedded`. The partner-built Zoom plugin for Claude, in Anthropic's knowledge-work-plugins repository, draws this distinction at the start of its reference on breakout rooms in Component View, because programmatic control of breakout rooms often depends on APIs supported for the view type in use.